A web developer wants Claude to sign in to her hosting dashboard during a browser task. Her first idea is to keep the password in a plain text note and hand it over when needed. She would rather leave it where it is already stored, in 1Password.

1Password for Claude makes the note unnecessary. Credentials are injected into the page through a secure channel that 1Password handles, outside of Claude's view. They stay encrypted in 1Password and under her control. Her part is to approve, swap, or deny each request in a 1Password prompt and confirm with biometrics. Claude learns which login was used but not the password itself.

This beta feature needs a paid Claude plan (Pro, Max, Ultra, Team, Enterprise), Claude Desktop on macOS, Claude in Chrome, and both the 1Password desktop app and browser extension.